Who decides which of an application's functions gets called? With Claude as the caller, a language model makes that choice from what has been said in the conversation. The rest of the work is what an engineer does for any typed interface: a schema is defined, a callback is handled, and a result is returned. This mix of familiar integration steps and a language model as caller is tool use on the Claude API.